**Access denied although the AWS credentials look right**

Valid AWS credentials don't help Claude Code on Claude Platform on AWS (Anthropic's API with AWS authentication) if a workspace API key is also present, because the key wins over SigV4. For `403 Forbidden` or `AccessDenied` errors in that situation, there are three remedies. Grant `aws-external-anthropic:CallWithBearerToken` to the principal using the key, since key use requires that action too. Replace an outdated key in the AWS Console at **Claude Platform on AWS → API keys**. Or return to AWS credentials by unsetting the variable that holds the key, `ANTHROPIC_AWS_API_KEY`.